**"Testing the edges" exercise**

"Testing the edges" is an exercise in Claude Academy's AI Fluency for K-12 Educators course. It gives educators a firsthand sense of what AI does well and where it falls down. The educator picks a topic they know cold, opens a chat with Claude, and runs three quick tests while jotting notes: versatility, hallucination, and knowledge cutoff plus reasoning. Deep familiarity with the topic matters because it lets the educator verify answers and spot an error instantly.